Before adopting the async Python pattern that reconnects, restarts and retries sends for Claude Managed Agents custom tools, check two versions in the environment. The installed `anthropic` SDK needs to be 2.19.0 or newer, and the interpreter needs to be Python 3.11 or newer. An older release of either falls short of what this pattern, the reference custom tool loop, requires.